Adding another tenant's ID to an agency's network allowlist for Claude for Government doesn't let anyone into that tenant without an account there. Valid credentials for a listed tenant remain necessary, and membership is not conferred by appearing behind the agency's proxy. The allowlist removes options and adds none. This one-way effect describes the `Anthropic-Allowed-Tenant-Ids` header used for tenant restrictions.